**A confirmation that omits the biggest loss**

You may confirm an action in claude.ai and permanently delete a comment that the prompt never named. When an organization cannot see an attestation's comment and the Security posture page has refused a save for that cause, the prompt for clearing normally leaves the comment out. Going ahead does remove the refusal. It also removes the comment for good and ends the attestation if it was still in effect.